**Boss says we need a Claude Enterprise sandbox before testing anything in the Compliance API. True?**

Only if you test beyond the Activity Feed. For the feed alone, a Claude Enterprise organization is unnecessary: an organization admin enables the Compliance API on an eligible standalone Claude Console test organization, then queries the feed with a new Admin API key.

The chat, file, project, and session endpoints are different. They take a Compliance Access Key and need a Claude Enterprise sandbox organization. To exercise every endpoint, link that sandbox to a Claude Console organization under the same parent. The Admin API key then covers the Activity Feed, and the Compliance Access Key covers the content endpoints.